A 3D printing service has Claude write a script that submits models to a slicing tool. Small parts slice in a minute, while large ones take half an hour, and the developer needs to know what to send back in each case.

This setup is programmatic tool calling on the Claude Messages API, where code that Claude wrote makes the tool call. Such a call can't receive a `status: "running"` result, and the code waits about 4 minutes for its answer.

For a small part that finishes within that time, the developer sends one final result when slicing is done. For a large part, she sends one final result within those 4 minutes and says in it that the work continues. Claude can get the output from a later tool call, for example a call to a custom tool that reports the slicing job's status.